**Stopping claude.ai skill downloads on one machine**

By default, a Claude Code terminal session signed in with a claude.ai account downloads the account's skills at startup. A user who doesn't want that on a given machine can switch it off in user settings, and an organization can do so through managed settings with an identical key. The value to use is `false`, and the key is `syncClaudeAiSkills`:

```json
{
  "syncClaudeAiSkills": false
}
```